# Email to workshop attendees: prepare your laptop for the Claude API session

Hello everyone,

Our session uses the Claude API from Python and from the terminal. Please finish these steps beforehand.

**1. Account.** Sign up for a Claude Console account at https://platform.claude.com/, or sign in to your existing one. Calls also need a credential, either an API key or a CLI sign-in. The session's exercises use an API key, so create one.

**2. Command-line tool.** Install `ant`, the Claude API's CLI, by whichever route suits your machine.

```bash
# macOS, Linux or WSL
curl -fsSL https://platform.claude.com/install/ant.sh | sh

# macOS with Homebrew
brew install anthropics/tap/ant

# from source, Go 1.26.11 or later
go install github.com/anthropics/anthropic-cli/v2/cmd/ant@latest
```

If you choose Go, the binary lands in `$(go env GOPATH)/bin`. Run `export PATH="$PATH:$(go env GOPATH)/bin"` if that directory isn't on your `PATH` yet.

On Windows, use the curl script inside Windows Subsystem for Linux (WSL). Should you later sign in with the CLI there, run your code inside WSL too, so that it finds the sign-in.

**3. Python SDK.** The Anthropic SDK for Python is the `anthropic` package. Install it in a virtual environment:

```bash
mkdir claude-quickstart && cd claude-quickstart
python3 -m venv .venv && source .venv/bin/activate
pip install anthropic
```

**4. On the day.** Set your key in the terminal you'll work in:

```bash
export ANTHROPIC_API_KEY="sk-ant-..."
```

This applies only to that shell session, so an export typed tonight won't carry into a new terminal tomorrow. Making it apply to every new shell, or setting it on Windows itself, takes separate configuration.